**Does a paused workflow run still count as open?**

*I drop runs from my active list once I see `workflow_run.status_idle`. A teammate says that's wrong.*

Your teammate is right. In Claude Managed Agents (beta), a workflow run, meaning one execution of an agent-written program that runs many agents, is open from its `workflow_run.created` event until its `workflow_run.status_ended` event. That holds whether the run is running or idle. Idle only means paused, for example at the session's budget, and such a run can resume.

Add the run to your list on `workflow_run.created` and remove it only on `workflow_run.status_ended`. Key the list by `workflow_run_id`, since a session can have several runs open at the same time.